**`data/connect-token` on an added MCP tunnel host**

`data/connect-token` stores the connect token of a Docker Compose host added to a Claude Enterprise MCP tunnel. Ask an Owner (Owner or Primary Owner) for a token named for this host, then run this from the deployment directory. The file gets mode `0400` and owner and group `65532`.

```bash
(
  sudo -v && printf 'Connect token: ' && read -rs TOKEN; echo
  [ -n "$TOKEN" ] && printf %s "$TOKEN" |
    sudo install -m 0400 -o 65532 -g 65532 /dev/stdin data/connect-token &&
    sudo ls -l data/connect-token
)
```

The listing shows the current time and a size above zero.